"One or more users named in the policy do not belong to a permitted customer." That message halts a Terraform run at a bike-rental app company, whose engineer never knowingly restricted anything. The firm's Google Cloud organization dates from late 2024.

He was applying the setup file for customer-owned storage, the Enterprise Frontier Safeguards (EFS, in beta) feature that puts a workspace's Sealed Safety Data in a bucket in his own cloud account. The cause is domain-restricted sharing, which permits IAM grants only to members of the organization. Google Cloud organizations created on or after May 3, 2024 have it on by default, so nobody had to enable it.

The setup file grants access to Anthropic's accounts, and the apply stops with an error like this one until they are allowed. He allows Anthropic's seven EFS service accounts and his project's own Cloud Storage service agent in the relevant constraints, then applies again.